**Asking a follow-up question that uses earlier results (Claude Agent SDK, Python)**

To let a second prompt build on the outcome of a first, send both from one open client. The sequence for a turn has two steps: await the call that sends the prompt, then loop over the returned messages until the agent finishes. Repeating the two steps before leaving the `async with` block gives the follow-up access to the first turn's findings. In the Claude Agent SDK for Python, the client is `ClaudeSDKClient`. With the client bound to the name `research_agent` and `messages` as a list, the two steps look like this:

```python
await research_agent.query("...")
async for msg in research_agent.receive_response():
    messages.append(msg)
```